Removing items from a Kit email marketing account through Claude is done with tools named for what they delete. Tags are deleted in bulk with `bulk_delete_tags`. A sequence goes with `delete_sequence` and a sequence email with `delete_sequence_email`, while `delete_broadcast` handles a broadcast and `delete_custom_field` a custom field. These tools are part of the Kit MCP, which links Claude directly to a creator's Kit account.